**`MantleClient` and `Anthropic\Bedrock\Client`: construction compared**

`MantleClient` and `Anthropic\Bedrock\Client` are both Amazon Bedrock clients in the Anthropic PHP SDK, yet they are not created the same way. `MantleClient`, for `bedrock-mantle`, is instantiated with `new` and the named argument `awsRegion`. `Anthropic\Bedrock\Client`, for `bedrock-runtime`, is obtained from a static constructor, either `::fromEnvironment()` or `::withCredentials()`.

```php
// bedrock-mantle; $region holds your AWS Region
$mantle = new Anthropic\Bedrock\MantleClient(awsRegion: $region);

// bedrock-runtime
$runtime = Anthropic\Bedrock\Client::fromEnvironment();
```